**Unfinished work replaced by a placeholder block**

When Claude Opus 5.6 is cut off soon after calling a tool or receiving a result, the work in progress may be represented by one closing `thinking` block, unless Resumable Messages is enabled, in which case none is added. The cut-off can come from `stop_sequence`, `max_tokens` or `model_context_window_exceeded`. That closing block is a progress update, the Claude API beta block type that supported models ordinarily use for notes before tool calls.